**Per-member connector usage on Claude Enterprise**

*How do I see which people used a connector? I only get `distinct_user_count`.*

Group the request by user. Rows from the beta Get Connector Usage endpoint include `user_id` only when the request grouped by `user_id`:

```bash
curl -G https://api.anthropic.com/v1/organizations/analytics/connectors \
    -d 'group_by[]=user_id' \
    -H 'anthropic-version: 2026-10-21' \
    -H "Authorization: Bearer $ANTHROPIC_API_KEY"
```

The value is a tagged user identifier, meaning an ID with a prefix, such as `user_...`. That same tagged form is what `filter[]` takes for the `user_id` dimension, so an ID from one response can scope a later request to that member. You need a Claude Enterprise organization and an API key with the `read:analytics` scope.